**Q: I inherited Go code built on an early 0.2.0 beta of the Anthropic SDK. It broke when I moved it to 0.2.0-beta.4. What changed there?**

Version 0.2.0-beta.4 of the Anthropic Go SDK (anthropic-sdk-go), released on 2025-05-18, had five breaking changes in the client. It renamed the `resp` package, changed array variant names, union variant names and core function names, and reworked param subunions while deduplicating types. Check your imports and those names first.

The release also added features that you may want once the code compiles: support for custom HTTP clients, reading the base URL from an environment variable, param struct overrides, and an escape hatch to omit required param fields.